**Troubleshooting: "One or more users named in the policy do not belong to a permitted customer"**

**Symptom.** While you set up customer-owned storage on Google Cloud Storage for Enterprise Frontier Safeguards (EFS, in beta on Claude Platform), the Terraform apply halts with this message or a similar one.

**Cause.** Domain-restricted sharing is on. It permits IAM grants only to members of your own organization, so the setup file can't grant access to Anthropic. Google Cloud organizations created on or after May 3, 2024 have it on by default.

**Fix.** Allow eight accounts. Seven belong to Anthropic, and the eighth is your project's own Cloud Storage service agent, which uses the bucket's encryption key. In a policy, every address takes the prefix `serviceAccount:`:

```text
serviceAccount:anthropic-efs-ingest@anthropic-storage-us.iam.gserviceaccount.com
serviceAccount:anthropic-efs-read@anthropic-storage-us.iam.gserviceaccount.com
serviceAccount:anthropic-efs-maintenance@anthropic-storage-us.iam.gserviceaccount.com
serviceAccount:anthropic-efs-media-erasure@anthropic-storage-us.iam.gserviceaccount.com
serviceAccount:anthropic-efs-verify@anthropic-storage-us.iam.gserviceaccount.com
serviceAccount:anthropic-efs-transcripts@anthropic-storage-us.iam.gserviceaccount.com
serviceAccount:anthropic-efs-review@anthropic-storage-us.iam.gserviceaccount.com
serviceAccount:service-123456789012@gs-project-accounts.iam.gserviceaccount.com
```

Replace `123456789012` in the final line with your project's number.

Update every constraint that applies to the project that will hold the bucket. `constraints/iam.managed.allowedPolicyMembers` lists individual accounts, so all eight entries go into it. `constraints/iam.allowedPolicyMemberDomains` lists only whole organizations, so the addresses can't be added there. One way to handle it is to enforce the managed constraint on the project with your own organization and these accounts, and then override the domain constraint.

**If the error comes back right after the edit.** Policy changes may need as long as 15 minutes to take effect. Give the change that time before you run the apply again.